Noteplan is a plugin listed in the Claude marketplace, at claude.com/marketplace/plugins/noteplan. The listing describes it in one line as an "MCP server for interacting with the NotePlan app on macOS." The name is written Noteplan on the listing, while the application that it connects to is written NotePlan. The page offers an "Add to Claude" link for the plugin, and macOS is the platform named in its description.